**I exported `CLAUDE_API_KEY` in my shell, but my Java program still gets a 401. Wrong name?**

Yes, the variable that holds the key is `ANTHROPIC_API_KEY`. In the Anthropic Java SDK, `AnthropicOkHttpClient.fromEnv()` can take these three settings from environment variables:

- `ANTHROPIC_API_KEY` for the API key
- `ANTHROPIC_AUTH_TOKEN` for an auth token
- `ANTHROPIC_BASE_URL` for the base URL, which defaults to `"https://api.anthropic.com"`

A client with no credential gets a 401 error from the Claude API, which matches your symptom. Rename the variable and create the client like this:

```java
AnthropicClient client = AnthropicOkHttpClient.fromEnv();
```

Each variable also has a matching Java system property, such as `anthropic.apiKey`, and that property takes precedence over its variable when both are set.